**Q: We're moving off our Claude API key to short-lived tokens. How do I make the code stop using the key, and confirm it did?**

There are two steps. First, unset the `ANTHROPIC_API_KEY` environment variable in every place your code runs. As long as it is set, the SDK and the `ant` CLI use it and don't look for a CLI sign-in or Workload Identity Federation, so any environment you miss keeps using the key.

Second, check which credential the CLI uses now:

```bash
ant auth status
```

A credential that your code passes to the SDK ranks above the environment variable, so remove the key from your client setup too if it's supplied there.